**Under the Admin API rate limit but still throttled**

Staying within the Admin API's rate limit doesn't guarantee that requests for Claude Academy enrollments succeed, because `GET /v1/organizations/academy/enrollments` has an extra limit that applies to it specifically. Send a single request at a time. When the organization has sent too many, the reply is an error in the usual Claude API format, with a header stating how many seconds to pause before retrying. That header is `retry-after`, and the status code is 429.